`Native CLI binary for <platform>-<arch> not found` is the error the TypeScript Agent SDK throws when your package manager skips optional dependencies. The SDK's bundled Claude Code binary is one of those optional dependencies, so it is missing. The fix is to set the `pathToClaudeCodeExecutable` option to a separately installed `claude` binary (the path below is a placeholder):

```typescript
import { query } from "@anthropic-ai/claude-agent-sdk";

for await (const message of query({
  prompt: "Hello",
  options: { pathToClaudeCodeExecutable: "/path/to/claude" },
})) {
  console.log(message);
}
```